21 CFR 312.32(a) holds the definitions on which FDA regulations base adverse event (AE) and serious adverse event (SAE) reporting for studies performed under an Investigational New Drug (IND) application. The requirement applies regardless of the AE or SAE definition written into the clinical trial protocol. The NIH/FDA clinical protocol template in Anthropic's clinical-trial-protocol skill (anthropics/healthcare repository) states this point twice, once in subsection 8.3.1 for AEs and again in subsection 8.3.2 for SAEs.